# Walkthrough: from no eval to a first report for a summarization app

A small service summarizes meeting notes with Claude, and its owner wants numbers before rewriting the prompt. The repository has no eval runner, and `node` is on PATH.

1. **Copy the scaffold.** The Claude API skill's `shared/evals/report/runner-scaffold.mjs` goes into the repository, here under `evals/`. Its `loadCases`, `runCase` and `gradeCase` functions are filled in for the service.

2. **Run the baseline.** The owner personally runs it once with `--approve-harness`. After that:

   ```bash
   node evals/runner-scaffold.mjs --variant baseline --reps 3
   ```

   `--model` and `--timeout-s` are the other two flags. The scaffold is already shaped for the skill's hillclimb loop, so testing a later prompt revision means passing `--variant v2`, with no restructuring.

3. **Build the report** from the project root:

   ```bash
   R="<base directory>/shared/evals/report"
   B="$R/build-report.mjs"; [ -f "$B" ] || B="$R/build-report-lite.mjs"
   node "$B" .claude/hillclimb/<flow>/
   ```

   The skill's base directory is typed out, not entered with `cd`, since the flow path is relative to the project.

4. **Expect the lite report.** The full viewer, `build-report.mjs`, offers all metric scores, side-channel columns, click-through transcripts with rendered tool calls and attachments, per-round diffs and trend charts. It and its `lib/` are not extracted with the skill, so it is usually missing.

Had the machine lacked both `node` and `bun`, nothing would have been installed. The runner would be written in the service's own language, emitting `results.jsonl` rows, `traces/<id>_rep<k>.json` and `errors.jsonl` under `baseline` / `v<N>` directories and following the fields in `shared/evals/report/SCHEMA.md`. The deliverable would then be a markdown table computed from `results.jsonl`, plus the trace file paths.